Lucía's listener crashes on the very first receipt in a fresh setup, because it tries to push onto a list that doesn't exist yet. She is extending the email-agent demo from anthropics/claude-agent-sdk-demos, where listeners are TypeScript scripts that respond to events such as new mail.

The demo's UI State and Components Specification has listeners update UI state, the persistent data that components render, by reading, modifying and writing it back:

```typescript
const stateId = 'financial_dashboard';

let state = await context.uiState.get<FinancialDashboardState>(stateId);
if (!state) {
  state = {
    expenses: [],
    income: [],
    categories: {},
    monthlyTotals: {}
  };
}

state.expenses.push(item);

await context.uiState.set(stateId, state);
```

`get` resolves to `null` when nothing is stored under that ID, which was Lucía's situation, so the code falls back to an initial object. After changing it in memory, she passes the whole object to `set`, not only the new item.